If you open something you made in a Claude chat and see "Publish" or "Share & copy link" where you expected "Share," you're looking at a legacy artifact. A different exception applies to Claude Cowork. Cowork artifacts created before August 19, 2026 follow their own sharing rules, and these older Cowork items are known as live artifacts.